`build-agent`, part of Anthropic's Small Business plugin, writes a reusable skill from a task that the owner demonstrates or describes. Its list of things to avoid includes "Do not hardcode the example." The case the owner walked through is only one instance of the task. Names, dates and amounts vary from one run to the next, while the sequence of steps does not. Claude is told to keep the sequence fixed in the new skill and to leave those changing details out of its fixed content.